**Turning on Enable Claude Tag in this channel**

The **Enable Claude Tag in this channel** switch brings Claude back to a Slack channel where it has been disabled. An Owner or a Claude Tag admin can turn it on:

1. Open `claude.ai/admin-settings/claude-tag`.
2. Under **Claude's access**, open the **Channels** tab and select the channel.
3. On the **General** tab, turn on **Enable Claude Tag in this channel**.

A mention in the channel confirms the result: Claude replies if the fix worked. This switch won't clear the Enterprise Grid notice about channels shared across Slack workspaces, which needs **Respond in all channels**.